# Troubleshooting: MCP servers that connect or fail unexpectedly in Claude Desktop on 3P

These entries cover managed configuration in Claude Desktop on 3P (third-party deployments).

**A plugin's local server stopped after an allowlist was added.** Once `allowedPluginMcpServers` is set, no entry can permit a plugin's `stdio` server. Claude Code also stops connecting servers configured by a user or project. Review any hook that checks actions through them, because those actions proceed by default.

**A server listed in `managedMcpServers` is refused to a plugin.** Look at its `transport`. A `policy-only` entry does not allow the server, so add its URL to `allowedPluginMcpServers`.

**A blocked server still connects.** `deniedPluginMcpServers` compares addresses only. Check the pattern first: `{"serverUrl": "https://*.example.com/*"}` covers neither `http://` nor `wss://` nor `example.com` itself, and a pattern lacking a scheme matches nothing. Then check whether the server is reached under another host name or IP, or through a plugin's local server. Blocking at every address takes `allowedPluginMcpServers`.

**Every remote plugin server is blocked.** Search `deniedPluginMcpServers` for an entry in a form other than `serverUrl`, such as `serverName`. Such entries are reported and shut out all remote plugin servers.

**A repository's `.mcp.json` servers do not load in Claude Code.** A server in `managedMcpServers` has this effect on users' and repositories' Claude Code files until January 6, 2027, at the earliest. Administrators who want the block to continue should move all devices to a version with `strictPluginOnlyCustomization` (19.56994.0 or later) and then set that key to `["mcp"]` before that date.